`invention-intake`, the skill that screens invention disclosures in Anthropic's ip-legal plugin (repository anthropics/claude-for-legal), notes that such disclosures are particularly common candidates for clean-team or heightened confidentiality when a matter is opened. It tells Claude to respect the confidentiality marking in `matter.md`, the file holding matter-specific context. Describing invention content as inherently sensitive, it also says not to summarize, quote, or reference that content outside privileged channels.